Federation rules act as the filter in Anthropic's Workload Identity Federation setup for GitHub Actions. When a workflow run presents its GitHub-signed identity token, the rule matches against the token's claims: `sub`, which encodes the repository and trigger, along with others such as `repository_owner` and `ref`. The outcome of that match determines whether the run can authenticate to the Claude API. Write each rule so that it covers only the workflow runs you intend to trust.